A data engineer installed his own add-on in Claude Desktop to reach company files. His workspace administrator notices that it reads documents Claude refuses through Anthropic's Microsoft 365 connector.

The refusals come from sensitivity label blocking, a beta for Claude Enterprise plans that blocks content by Microsoft Purview label. Local MCP servers and desktop extensions that people add themselves in Claude Desktop aren't covered by it, so adding more labels to the list won't close this route.

To stop these add-ons for people signed in to the organization, the administrator changes two settings in Organization settings > Plugins > Connectors (beta):

1. Turn off "Allow local MCP servers."
2. Choose "Block all desktop extensions."

A policy on the computer can override these settings, so the administrator should also check for one on the engineer's machine.